**`--threshold` in `claude plugin eval`**

`--threshold` sets the score that eval cases must reach in Claude Code's `claude plugin eval`. Its default is 1.0, a perfect score, so with no setting the command exits 1 whenever any case scores below perfect. Choose a value that matches the score you require. Meeting the threshold doesn't guarantee a clean exit, since other causes, such as a case file that failed to load, also produce exit code 1.

```bash
claude plugin eval . --threshold 0.8
```